Ji-woo Van der Merwe leads a game studio's tools team, and a new writer needs to be added to the studio's Claude workspace. Ji-woo already has a script that lists the workspace's members and wonders whether adding someone requires a separate address.

It does not. In the Claude API's beta organization endpoints, Create Workspace Member uses the same path as List Workspace Members. The HTTP method is what separates them: GET lists, POST creates.

```
GET  /v1/organizations/workspaces/{workspace_id}/members
POST /v1/organizations/workspaces/{workspace_id}/members
```

To add the writer, Ji-woo sends a POST to `/v1/organizations/workspaces/{workspace_id}/members`, with `{workspace_id}` set to the studio's workspace. The path ends at `/members` and has no `{user_id}` segment. A POST to the longer path that does end in `{user_id}` is Update Workspace Member, so the script has to use the shorter path for creation.